# Code review: a Python summarizer for Claude Code telemetry events

The functions below receive the attributes of Claude Code's OpenTelemetry events as Python dictionaries. `error_row` handles `claude_code.api_error`, logged for failed API requests. `body_row` handles `claude_code.api_request_body`, logged when `OTEL_LOG_RAW_API_BODIES` is set.

```python
def error_row(attrs):
    return {
        "id": attrs["request_id"],
        "status": attrs["status_code"],
        "total_tries": attrs["attempt"] + 1,
    }

def body_row(attrs):
    return {"bytes": attrs["body_length"], "join_key": attrs["model"]}
```

**`request_id` may not exist.** The server's ID, shaped like `"req_011..."`, is never produced for some timeouts and connection errors. Fall back to `client_request_id`, the client-generated UUID that travels in the `x-client-request-id` header.

**`status_code` may not exist either.** It is a numeric HTTP status, omitted for non-HTTP errors such as connection failures.

**The `+ 1` overcounts.** `attempt` already includes the initial request.

**`bytes` is right in only one mode.** `body_length` is the untruncated length in UTF-8 bytes under `OTEL_LOG_RAW_API_BODIES=file:<dir>`, but in UTF-16 code units under `OTEL_LOG_RAW_API_BODIES=1`.

**`model` can't pair a request with its response.** Use `request_body_id`, a UUID for one attempt's request body that the successful attempt's `api_response_body` event also carries. It requires Claude Code v2.1.274 or later.

```python
def error_row(attrs):
    return {
        "id": attrs.get("request_id") or attrs.get("client_request_id"),
        "status": attrs.get("status_code"),
        "total_tries": attrs["attempt"],
    }

def body_row(attrs):
    file_mode = "body_ref" in attrs
    return {
        "length": attrs["body_length"],
        "unit": "utf8_bytes" if file_mode else "utf16_code_units",
        "join_key": attrs.get("request_body_id"),
    }
```

The `body_ref` test works because only file mode emits that attribute.